Priya runs the platform team's Slack channel, and during outages someone always has to leave the conversation, open a browser tab, and paste in who is on call and what the latest alert says. She wants Claude to look that up itself.

Claude Tag's PagerDuty connector fits. Once an admin connects PagerDuty, Claude can read incidents and on-call schedules during incident work, and it can do so in any channel where the connector is turned on.

Priya also asked whose login Claude would be using. Claude Tag connects to PagerDuty with its own credential, an API key created for it, and not with a person's credential. Nobody on her team has to lend Claude their PagerDuty account for it to answer questions about the current incident or the on-call rotation.